A VerifiableUnit is what each component or feature registers in Verifiable React, the todo sample in anthropics/cwc-workshops. Units live in `src/verify/specs/`, with one `.verify.ts` file per unit. Each has three parts. The first is a Zod schema for its props. The second is a set of fixtures, which are named, reproducible render configurations that can include optional imperative `act()` steps to drive interaction. The third is a set of invariants, meaning predicates that must hold over the mounted DOM.